**The `skills` array and its 200-skill cap in Claude for M365**

The `skills` array is the list of admin-provisioned skills that a bootstrap endpoint (`bootstrap_url`) can return to Claude for M365, the Claude add-ins for Excel, PowerPoint, Word and Outlook, when they are deployed through Amazon Bedrock, Google Cloud Vertex AI, Microsoft Foundry or an LLM gateway. From each response, the add-in keeps the first 200 skill names in array order. No setting raises or lowers that number. Skills that users upload and built-in skills are not counted. Because order decides what is kept, list the most important skills first.